**We bought a Priority Tier commitment, so everything on those requests is prepaid and nothing extra gets charged, right?**

Two things are still charged. First, web search on requests served under a Priority Tier commitment is billed at the standard rate. Second, requests beyond your committed capacity are served at the standard tier and priced at the standard tier.

What the commitment covers is the token cost of requests served under it. In the Usage and Cost Analytics API (beta), those requests carry `service_tier: "priority"` on the usage endpoint and add zero token cost to `amount` and `list_amount` on the cost endpoint. To separate charges by kind, call `GET /v1/organizations/analytics/cost` with `group_by[]=cost_type`, which gives `web_search` its own row.